**Chronological or reverse order for Managed Agents events**

Events listed from a Managed Agents session arrive in chronological order when no sort direction is requested, arranged by the `processed_at` value of each event. A client that wants the reverse, with the most recently processed events first, asks for descending order. On the beta Claude API endpoint `GET /v1/sessions/{session_id}/events` (List Events), that choice is made with the `order` query parameter: `"desc"` for descending, or `"asc"`, the default, for ascending.